No credentials are needed to search documentation or to call mock tools through the official Porkbun MCP server. Its Claude marketplace listing names those two groups, documentation-search and mock, as the tools that run without credentials. The server appears in the marketplace as the Porkbun plugin, which connects assistants to the Porkbun v3 API.